**Can I feed the raw Activity Feed response text into SHA-256 and get something that matches the transparency log?**

No, the event has to be turned into a leaf entry first. In the Access Transparency transparency log (beta, read through Claude's Compliance API), a leaf is the record the log commits for one event. Its entry has two parts: a single schema-version byte, then canonical JSON of that version's fields, following RFC 8785 (JSON Canonicalization Scheme). The values come from the event exactly as the Activity Feed (`GET /v1/compliance/activities`) serves it.

The version byte selects a leaf version, which is a fixed set of fields where each field is either required or optional. Raw response text fails because it can carry keys outside that set and is not canonicalized.